# Two kinds of identifier in `anthropic_beta_claude_tag_slack_channels`

Anyone querying Claude Tag's Slack channels through the Anthropic Terraform provider meets two families of identifier: those that Slack assigns, and the `id` values on the workspace and channel objects. The `anthropic_beta_claude_tag_slack_channels` data source accepts Slack's identifiers as input and returns both kinds for each channel.

| Identifier | Whose it is | Form | Use as an argument |
|---|---|---|---|
| `slack.workspace_id` | Slack's | Starts with `T`, such as `T0123ABCD` | Goes in the required `slack_workspace_id` |
| Workspace object's `id` | The object's own | A different value | Not what `slack_workspace_id` takes |
| `slack.channel_id` | Slack's | Starts with `C` or `G`, such as `C0456EFGH` | Goes in the optional `slack_channel_id` |
| Channel object's `id` | The object's own | Starts with `slch_` | Not what `slack_channel_id` takes |

Both arguments are strings. Only the workspace argument is mandatory. Adding `slack_channel_id` narrows the result to that one channel, and the result is empty if the channel is not set up.

The `slch_` identifier is stable under conditions. It holds for as long as the channel is set up, with one exception: a channel that is not configured can be given a new one. Removing a channel and setting it up again also produces a new `id`. In either case the previous `id` keeps returning 404, and the way to recover the current one is a lookup by Slack's identifiers.

The `created_at` attribute is tied to the channel object's `id`. It records when the channel was set up, by whichever route, and remains fixed for as long as the `id` does.